Third person is the required point of view for the `description` field of an Agent Skill. "Processes Excel files and generates reports" follows the rule. "I can help you process Excel files" uses first person and "You can use this to process Excel files" uses second person, so both should be avoided. The reason is placement: the description is injected into the system prompt, where an inconsistent point of view can cause problems with discovery, meaning Claude's ability to find and select the Skill.

```yaml
description: Processes Excel files and generates reports
```